Six standard tenors make up the swap curve in the partner-built LSEG plugin for Claude: 2Y, 5Y, 7Y, 10Y, 20Y and 30Y. For every one of these maturities Claude records a par swap rate and a DV01 (the change in value per basis point of rate movement). The `/analyze-swap-curve` command instructs Claude to obtain these figures, in its step named "Build the Swap Curve", by calling LSEG's `ir_swap` tool in price mode.